Step 3 of `tres-invoice-bill-matching`, a skill in the TRES Finance plugin for Claude Code, fetches whichever object the user already knows and produces ranked match suggestions for the other side. The skill pairs blockchain transactions in the TRES ledger with invoices or bills in a connected ERP (Xero, QuickBooks Online or NetSuite). Step 3 has two branches: Branch A for a user who has a transaction hash, and Branch B for a user who has an invoice/bill ID or number. When the user supplies both, Claude is told to skip ahead to Step 5, since the match is already determined.